To save API calls, a developer at a property management company stores each day's Claude spending once and marks the row as done forever. Months later, her stored sums no longer match a fresh request.

Write-once storage does not fit the cost and usage endpoints of the Claude Enterprise Analytics API. Values can change after they first appear, and no fixed date makes a month's values final. Each cost or usage response includes a `data_refreshed_at` timestamp. Data after that time is incomplete, and earlier data might be incomplete too.

She should save `data_refreshed_at` beside the figures and request past days again, replacing stored rows for recent days instead of merging them so that no cost is counted twice. These endpoints apply to usage-based Enterprise plans (on seat-based plans, usage credits only). They are legacy but supported, and new integrations should use the Usage and Cost Analytics API.